Whose page it is, what it does and when it was made: a reader learns these three things at the top of any artifact, the HTML page a skill produces in Anthropic's Small Business plugin. The business name appears there, replaced by the plugin's name when the business is not yet known, alongside a one-line statement of the page's job and the generation date. Hero banners and illustrations are excluded. All artifacts open in this same way, using the `.page-header` component from `small-business/shared/artifact-style.md`.